A property-management startup has just finished sorting the remaining eval failures of its Claude-powered tenant messaging agent by cause. No prompt was edited this round, so the developer is unsure what to record, and is tempted to follow with one big rewrite aimed at everything.

The `/claude-api hillclimb` workflow, which iterates on a Claude app against a fixed eval, handles both points. Each round has a `vN/` directory. In a categorization round, the count for each root-cause bucket goes into `vN/change.md` in place of the usual content diff. The user is told that N of the remaining M failures are not artifact gaps (facts missing from the tuned content), along with what each cluster needs.

Fixes are then dispatched per bucket: content for artifact gaps, a grader fix for grader disagreements, harness repair for infra errors, reorganization for structural failures, and more reps or a new target for variance.